`history.md` is a matter's event log in the commercial-legal plugin's matter-workspace skill (anthropics/claude-for-legal). It is append-only, and the most recent entry goes at the top. The skill seeds it with one dated entry, which notes that intake was completed, the slug, the active status and any initial context worth preserving beyond matter.md:

```markdown
## [YYYY-MM-DD] — Matter opened

Intake completed. Slug: `[slug]`. Status: active.
[Any initial context worth preserving beyond matter.md — e.g., "Opened in response to inbound MSA draft from [counterparty]."]
```